Which factors matter to an application decides what a Claude ticket routing evaluation should measure, so some teams might need axes beyond the ones in Anthropic's example. Whatever is measured, the evaluation cannot run until test cases have been developed. The example itself tracks whether the predicted intent of a support ticket is right and how much each prediction costs, under the names accuracy and cost per classification.